**Unused variable when archiving an agent**

*The Go compiler complains that my result variable is never used when I archive a Claude Managed Agents agent. I only care whether it worked. What's the tidy way to write this?*

Discard the result with the blank identifier and keep only the error. The Anthropic Go SDK method is `client.Beta.Agents.Archive`, and it takes the context, the agent ID and an empty `anthropic.BetaAgentArchiveParams{}`:

```go
_, err = client.Beta.Agents.Archive(ctx, agent.ID, anthropic.BetaAgentArchiveParams{})
if err != nil {
    panic(err)
}
```

The `_, err =` form reuses an `err` variable declared earlier, for example by the call that created or updated the agent. Checking `err` afterwards tells you whether the archive call succeeded.